An internal communications writer at an engineering consultancy posted a chart of hours saved with AI. It drew little response, and no other team asked to try the tools.

Anthropic's Enterprise AI Transformation Guide explains why in Step 3, "Scale impact": "Numbers alone rarely inspire action." Executives and employees, it says, need stories that bring data to life, so organizations should create narratives around quantified results.

The guide illustrates this with a hypothetical sales team that reduces proposal turnaround from 5 days to 2 hours using AI. Its advice for that case is to share the story and not just report the metric.

For the writer, the chart stays, because the narrative is built around quantified results. What he adds is the story of the team behind the number.